A graduate student building a quantitative finance project wants Claude to work with market data rather than only talk about markets in general terms. She needs prices, company figures and news in one place, and she does not know where to find a tool that connects such data to Claude.

The Alpha Vantage MCP Server answers this need. It is listed in the Claude marketplace on claude.com, where an "Add to Claude" link lets her add it. The server provides stock market data across stocks, options, fundamentals, earnings, SEC filings, indices, news, exchange rates and commodities, along with other trading signals. Its listing presents this data as meant to power a quantitative finance workflow, which matches her project. She opens the Alpha Vantage page at claude.com/marketplace/plugins/alpha-vantage and selects "Add to Claude", which opens in a new tab.